Claude stood out to Zingage, the home care AI agent company that evaluated Sonnet 4.5 and Opus 4.5, for its structured tool calling, according to Anthropic's case study. It gave Zingage the precision to orchestrate across an electronic medical record (EMR), a phone system, and multiple communication channels while keeping protected health information (PHI) properly contained. The case study adds that Claude's contextual reasoning let Zingage build agents that weigh genuine tradeoffs, such as contacting a dementia patient's family versus silently restaffing, rather than pattern-matching to the most common response.